**Setting the agents-md option**

The option of Claude Code's built-in agents-md plugin appears in `/config` as the row "Project instructions", a picker over the four values of `instructionFiles`, each described there. It can also be written by hand:

```json
{
  "pluginConfigs": {
    "agents-md@builtin": {
      "options": { "instructionFiles": "claude-md-and-agents-md" }
    }
  }
}
```

This goes in user settings (`~/.claude/settings.json`), `--settings` or managed settings. A project's `.claude/settings.json` is not read for plugin options.